The backend of a podcast show-notes generator calls three different URL paths on Claude Platform, and its developer is adding a comment above each call that records how data is handled there. She expects to look up three separate answers.

One answer covers them all. `/v1/agents`, `/v1/sessions` and `/v1/environments` share the data handling status of Claude Managed Agents, the beta product in which an agent (a reusable, versioned configuration) is referenced by ID whenever a session starts. That status has two parts. For HIPAA it is "Not eligible". For zero data retention (ZDR) it is also "Not eligible", and self-hosted Managed Agents under Legacy ZDR is the single exception.

She can therefore write the comment once and point all three calls to it:

```text
/v1/agents, /v1/sessions, /v1/environments
HIPAA: Not eligible
ZDR:   Not eligible (exception: self-hosted Managed Agents under Legacy ZDR)
```